**Q: How do I see which version of Anthropic's zero data retention eligibility list is current, without pulling the file? Python, please.**

List the versions for the `efs_edc_20261119` policy with `limit=1`, which returns the newest one. This beta call works only on the Claude API, and the Python SDK sends the required `platform-efs-attestation-2026-11-05` beta for you.

```python
client = anthropic.Anthropic()

page = client.beta.user_profiles.eligibility_lists.list(
    policy="efs_edc_20261119",
    limit=1,
)

for version in page.data:
    print(version.id, version.file.size_bytes, version.file.sha256)
```

`version.id` is the `elst_` ID of that version, while `version.file.size_bytes` and `version.file.sha256` describe its CSV file. Each entry in `data` also has a `type` of `eligibility_list`, a `policy` and a `created_at` timestamp. The response carries a `next_page` field beside `data`.